Reviewing a session transcript, a team lead named Ingrid sees Claude perform a lookup step just before it first uses one of its tools. She is writing deny rules for her team and wonders what this lookup is and whether it matters.

The step is Claude Code's built-in `ToolSearch` tool. When tool search is enabled, `ToolSearch` searches for deferred tools, meaning tools that have not been loaded yet, and loads them. That is the lookup Ingrid saw. With tool search enabled, it also handles the wait for MCP servers that are still connecting in the background. Permission rules use exact tool names, so she should check that no entry in `permissions.deny` names `ToolSearch` unless she intends to block that loading step.